A platform lead at a logistics company keeps a wiki page of things Claude should and should not do on its own in Auto mode, and he would prefer to ship those rules to every laptop as configuration.

Claude Desktop v6.28899.2 (2026-11-19) added a managed key for that purpose: `autoModeRules`, an object that holds Auto mode rules. MDM deployments (plist or registry) use the name `autoModeRules`. In JSON, for non-MDM users or Bootstrap, the object lives at `workspace.autoModeRules` and has four arrays of strings, `allow`, `soft_deny`, `hard_deny` and `environment`, plus one boolean, `classifyAllShell`. The shape, with placeholders, is:

```json
{
  "workspace": {
    "autoModeRules": {
      "allow": ["<string>"],
      "soft_deny": ["<string>"],
      "hard_deny": ["<string>"],
      "environment": ["<string>"],
      "classifyAllShell": "<boolean>"
    }
  }
}
```

All devices need the update before the key goes into a device profile, because older Linux and Windows versions can refuse that profile.